**How to review the core terms of a DPA with Anthropic's compliance-check skill**

A DPA is a Data Processing Agreement or Data Processing Addendum. It sets the terms on which a processor handles personal data under a controller's instructions. The compliance-check skill in the legal plugin of Anthropic's knowledge-work-plugins repository contains a DPA Review Checklist, whose opening checks fall into three steps.

1. **Confirm the GDPR Article 28 required elements.** The document should define its subject matter and duration, describe the nature and purpose of the processing, state the type of personal data, identify the categories of data subjects, and set out the controller's obligations and rights.

2. **Check the processor's own commitments.** The processor should process only on the controller's documented instructions, with an exception for legal requirements. Personnel authorized to process should have committed to confidentiality. Appropriate technical and organizational security measures should be described, with reference to Article 32. The processor should also agree to help the controller with data subject requests, security obligations, breach notification, data protection impact assessments (DPIAs) and prior consultation.

3. **Follow the chain to sub-processors.** Look for a written authorization requirement, either general or specific. When authorization is general, the controller should be notified of changes and have an opportunity to object. A written agreement should bind sub-processors to the same obligations, and the processor should remain liable for their performance. Blanket authorization without notification is flagged as a loss of control over the processing chain, and the skill's standard position is to require notification with a right to object.

The skill does not provide legal advice, and it says that qualified legal professionals should review compliance assessments.